**A real user instruction handled with suspicion by Claude Sonnet 5.5**

Occasionally Claude Sonnet 5.5 regards something the user actually wrote as if it might have been planted by an attacker. The cause is defensive training. The model has learned not to obey malicious instructions hidden in material it reads mid-task, such as the output of a tool, and an authentic user message can resemble that pattern. Attacks delivered through such content are called indirect prompt injection.